**Q: I clicked "Send Invites" in the Claude Console a minute ago. What happens now, and how can I tell it went through?**

Two things follow. Each person you invited to your Claude Console organization receives an invite by email, and each one shows up on the Members list with a "Pending" badge.

To check, open the Members page at platform.claude.com/settings/members and look for the people you added. A "Pending" badge beside a user marks them as newly invited. They have three weeks to accept the invitation via email. If you sent one by mistake, an organization Admin can revoke it from that page by clicking the trash can icon to the right of the "Pending" user and confirming with "Revoke."